Two rounds of an attempt on a number theory conjecture have gone by with nothing that shortens the argument, and the postdoc watching it wants to know what happens next. In the `/math-proof:siege` skill of the math-proof plugin, from round ESC_ROUND on, the plan brief tells the judge (the sub-agent that plans each round) to write 'main line stalled — no universal progress' and to say in one line how its sketch or decomposition differs from last round's. The judge must not open another special case or turn to other routes for breadth. Unless it is now to return to an already proved goal and conclude, the round's wave of questions goes to the missing statement, the one unproved step of its chain. What changes is the judge's own sketch: a different mechanism for the same statement, or a different decomposition with a different missing statement.